Signing keys written directly into a Terraform configuration stay fixed until someone edits that configuration. For a Workload Identity Federation issuer on the Claude API, this ties key rotation to configuration changes. The recommended approach with the Anthropic Terraform provider is OIDC discovery, through which the issuer locates its signing keys. The place to keep free of inline keys is the issuer's `jwks` attribute.